Where an output gets written in Anthropic's privacy-legal plugin (claude-for-legal repository) is chosen by the substantive skill producing it, which is told only which matter folder is active and not what belongs there. Whether reading across matters is suitable is likewise not judged by the workspace layer; the `Cross-matter context` flag in the practice-level CLAUDE.md is read and followed as set. Both limits, no auto-routing of outputs and no ruling on cross-matter access, belong to the matter-workspace skill.